An IT consultant has only a slight reason to write to a prospect and knows little about the person or the company. She asks whether more background data would rescue the email. In the outreach-composer skill from Anthropic's Small Business plugin, the answer is a qualified yes.

Apollo or Clay, when connected, can fill in contact and company detail such as role, tenure, company size and tech stack. That detail can make a thin hook usable, a hook being the specific thing about a prospect that gives the message a reason to exist. The skill describes these as the kind of specifics that keep a message from reading as generic.

There is a limit. The skill calls this enrichment data, not a hook on its own, so a job title or a headcount does not replace a real hook.